Fable, Mythos, Opus, Sonnet and Haiku models all appear among those supported for GitHub access in Claude Managed Agents (beta). The exact IDs are:

| Family | Model IDs |
| --- | --- |
| Fable | `claude-fable-5-2`, `claude-fable-5-1`, `claude-fable-5` |
| Mythos | `claude-mythos-5-2`, `claude-mythos-5-1`, `claude-mythos-5`, `claude-mythos-preview` |
| Opus | `claude-opus-5-6`, `claude-opus-5-5`, `claude-opus-5`, `claude-opus-4-8`, `claude-opus-4-7`, `claude-opus-4-6`, `claude-opus-4-5-20251101` |
| Sonnet | `claude-sonnet-5-6`, `claude-sonnet-5-5`, `claude-sonnet-5`, `claude-sonnet-4-6` |
| Haiku | `claude-haiku-5-5`, `claude-haiku-4-5-20251001` |